A blind policy researcher uses VoiceOver, a screen reader. When he types in a Claude Docs doc in Claude Desktop, or moves through the paragraphs, VoiceOver says nothing about the text. He tries Chrome 151 and meets the same silence.

Both setups fall under a current limitation. In Chrome versions 150 to 152, and in Claude Desktop, VoiceOver doesn't read text as a person types or moves through it in a Claude Docs doc.

He has two ways forward. He can update to Chrome 153 or later and open the doc there, or he can use Safari, which works for docs too. Since docs are saved to his Claude account, he will find the same doc in the Artifacts tab when he signs in to Claude on the web.